**Q: Once the Zoom plugin's meeting dashboard example has an access token, how does it look up a meeting, and what does my caller actually get back?**

The example, found in partner-built/zoom-plugin of the anthropics/knowledge-work-plugins repository, sends `GET https://api.zoom.us/v2/meetings/{meetingId}` with the token in an `Authorization: Bearer` header:

```javascript
const response = await axios.get(
  `https://api.zoom.us/v2/meetings/${meetingId}`,
  { headers: { 'Authorization': `Bearer ${token}` } }
);
```

Your caller, hitting the example's `GET /api/meetings/:meetingId` route, receives five fields from Zoom's answer rather than the whole object: `id`, `topic`, `start_time`, `join_url` and `host_email`. They arrive inside a `meeting` object, next to `success: true` and the message "Meeting tracked. Events will be received via webhook."